**Q: Our RAG app uses Claude on Vertex AI. A question about engineering came back with text from a totally unrelated part of the report. How does that even happen?**

Poor chunking is one known cause. In RAG (Retrieval Augmented Generation), a document is split into pieces called chunks, and retrieved chunks go into the prompt. If the split is done badly, a chunk can be pulled in because it contains a word from the question used in a different sense.

Take a document with one section on medical research and another on software engineering. A user asks, "How many bugs did engineers fix this year?" and might get medical research content instead of software engineering content, simply because the medical section happened to contain the word "bug".